Every action Claude Code takes produces an event; tool calls, permission requests, and the drawing of part of the screen are examples. Custom code can attach to one of those events in four positions: ahead of it, following it, in place of it, or wrapped around it with code on both sides. The function that attaches this way is what Anthropic calls a mod, written in TypeScript and introduced on October 1, 2026.